# Code review: a custom tool worker for Managed Agents on Amazon Bedrock

This Python worker processes events, parsed as dictionaries, from a beta Managed Agents session on Amazon Bedrock. `run_and_reply`, `confirm` and `pending` are the team's own helpers.

```python
if event["type"] == "agent.custom_tool_use":
    pending.add(event["id"])
elif event["type"] == "session.status_idle":
    for call_id in list(pending):
        run_and_reply(call_id)
```

**Comment 1: it waits when it should act.** A call that carries `evaluated_permission` needs handling on arrival. The session keeps `running` while other work remains, so the idle event could be far off or never come.

**Comment 2: it ignores the decision.** Only `allow` means run the tool and send `user.custom_tool_result`. `ask` calls for a `user.tool_confirmation`, and `deny` forbids running it.

**Comment 3: any idle event releases everything.** A call without `evaluated_permission` may have been refused by the server. It may run only once its id is listed in an idle event's `stop_reason.event_ids`, however long that takes, and that may never happen.

```python
if event["type"] == "agent.custom_tool_use":
    decision = event.get("evaluated_permission")
    if decision == "allow":
        run_and_reply(event["id"])
    elif decision == "ask":
        confirm(event["id"])
    elif decision is None:
        pending.add(event["id"])
elif event["type"] == "session.status_idle":
    for call_id in event["stop_reason"].get("event_ids", []):
        if call_id in pending:
            pending.remove(call_id)
            run_and_reply(call_id)
```

**Comment 4: cancellation is still missing.** The server may close a call early, at an interrupt for instance. A result that we never sent then appears for that id on the calling thread. The worker must drop the id, halt a running tool and send nothing more for it.

**Comment 5: leave built-in results alone.** Sandbox calls normally get `user.tool_result` rather than `agent.tool_result`, even if the sandbox never starts or stops answering. Clients can send neither event.